Run tools only when a Claude API response stops with the stop reason `tool_use`. That advice is valid on Claude 5.5 and earlier models, Claude Mythos Preview included, as well as on later ones. It is the single part that carries over to the earlier models from the structured outputs troubleshooting entry on `strict: true` tools titled "A strict tool call is missing or cut off".